Hana, a first-line manager, sees that one rep's numbers jumped and asks Claude to show the individual things he did. Until she asked, her report held only totals, and that is by design in the Common Room plugin's manager-report skill.

The skill drills down to individual actions only when asked, or for five rows when preparing a 1:1 meeting with a rep. The drill-down query keeps the same filters as the report and uses these settings:

```
metrics: ["actions"]
groupBy: ["action"]
```

The `limit` is 25 at most, because larger pages exceed the response size. These rows are for looking at specific actions. For counts, the skill relies on `commonroom_query_analytics`, which totals on the server, and it tells Claude never to page through action rows to count things itself.